**Q: I assumed every existing MCP extension had to be re-proposed under the new lifecycle, probably with a new identifier. Do I need to update my implementation?**

That assumption is mistaken. When SEP-3392 (Extension Lifecycle, created 2026-09-25) classified the existing Model Context Protocol extensions by stage, none of them needed a new SEP, the project's formal proposal. Each extension's earlier SEP counts as the one for its assigned stage, and for `ext-server-card` that is SEP-2127. Identifiers and wire behavior stayed the same, so the classification changed nothing that your code exchanges with peers.

One gap had to be filled. A Beta extension states an intended destination, Core or Stable, and the older SEPs name none. The Extension Maintainers of each Beta extension therefore record it on the extensions page, where every extension is listed with its stage.